Support for calling Claude Opus 4.5 from C# reached the Anthropic C# SDK on 2025-11-24. Four other API capabilities came with the model: Computer Use v5, Autocompaction, Effort and the advanced tool use features. The release that first listed all of these was version 10.3.0, which followed 10.2.0 (2025-11-20) and preceded 10.4.0 (2025-11-25).